# How to Address Claude Sonnet 5 on Each Platform

Claude Sonnet 5 is offered on seven platforms, and three different model ID strings cover them. A model ID is the identifier a request uses to select the model.

**Step 1: Find the ID for your platform.**

| Platform | Model ID |
| :-- | :-- |
| Claude API | `claude-sonnet-5` |
| Claude Platform on AWS | `claude-sonnet-5` |
| Microsoft Foundry | `claude-sonnet-5` |
| Claude Models on Google Cloud (Google managed) | `claude-sonnet-5` |
| Claude Models on Google Cloud (Anthropic managed) | `claude-sonnet-5` |
| Amazon Bedrock | `anthropic.claude-sonnet-5` |
| Amazon Bedrock (bedrock-runtime) | `global.anthropic.claude-sonnet-5` |

Only the two Bedrock entries carry a prefix. Claude Platform on AWS is a separate listing from Amazon Bedrock and uses the plain ID.

**Step 2: Remove sampling parameters.** Claude Sonnet 5 answers with a 400 error when a request sets `temperature`, `top_p`, or `top_k`. Strip all three from any request template you reuse.

**Step 3: Choose an effort level.** The `effort` parameter steers how deeply the model thinks. For Claude Sonnet 5 it defaults to `high` on the Claude API and in Claude Code. Pick a level for each workload.

**Step 4: Look up limits in code.** The Models API lets a program query the limits and capabilities of Claude Sonnet 5. For reference, the model has a 1M-token context window, returns up to 128K tokens on the synchronous Messages API, reads text and images, and writes text.